**Multi-cloud shop here: AWS, Google Cloud and Azure. Are mid-conversation system messages a Claude API-only preview?**

No. Mid-conversation system messages (a `role: "system"` message appended to `messages` to add instructions partway through a conversation) are stable on all of these platforms, on supported models such as `claude-opus-5-6`:

- Claude API
- Amazon Bedrock
- Claude Platform on AWS
- Claude Models on Google Cloud (Anthropic managed)
- Claude Models on Google Cloud (Google managed)
- Microsoft Foundry

One exception affects your AWS path. On Amazon Bedrock's `bedrock-runtime`, the feature is available through InvokeModel only and not through Converse, so check which of the two operations your Bedrock code calls before relying on it.